**Removed the `thinking` field, and thinking vanished**

*A teammate said adaptive thinking is just what you get when you send nothing. I deleted the field on Claude Opus 4.6 and there are no thinking blocks anymore. What happened?*

Your teammate's rule holds only for models where thinking is always on or on by default. On Claude 5 and later models and Claude Mythos Preview, a Claude API request that omits `thinking` (`Thinking` in C# and Go) runs with thinking on. On other models, Claude Opus 4.6 included, omitting it turns thinking off.

To get adaptive thinking there, where Claude determines when and how much to reason, set the field explicitly and include no `budget_tokens`:

```text
thinking: {type: "adaptive"}
```